**Site permissions on the Claude in Chrome page**

The **Claude in Chrome** page in **Organization settings** on claude.ai controls which sites Anthropic's browser extension may work on. An admin chooses between two approaches: every site except the blocked ones, or only the allowed sites. The **Add websites** button then adds sites. For an organization on Claude Desktop on third-party (3P) managed from the Enterprise Admin Console, these site permissions are the same ones that the built-in browser uses.